At a logistics company, an engineering manager named Tomás has asked one of his developers to send an improvement upstream to the Rust library that they use to call the Claude API. The code was written on company time, so the company may have rights in it, and Tomás wants to know who ought to sign for it.

The contributing guide of the Anthropic SDK for Rust (anthropics/anthropic-sdk-rust on GitHub) covers this case. When someone contributes on behalf of an employer, and that employer may have rights in the contribution, the employer should sign Anthropic's Corporate CLA, the Contributor License Agreement for companies. Both conditions hold here: the developer acts for the company, and the company may have rights in the work.

To arrange the Corporate CLA, Tomás or the developer contacts opensource-cla@anthropic.com.